Resource annotations help clients understand how to use a resource in the Model Context Protocol (MCP), version 2026-07-28. They are not limited to regular MCP resources. A resource link, which is prompt message content of type `resource_link` that gives the client a URI to fetch, supports the same Resource annotations as a regular resource does.